Fallbacks in the Anthropic Ruby SDK arrived in three steps. Version 1.47.0 (2026-06-09) added support for server-side fallbacks on refusal. Version 1.54.0 (2026-07-01) added a client-side fallbacks middleware, meant for API providers that do not support server-side fallbacks. Version 1.59.0 (2026-07-24) then expanded the client-side fallback credit token types and added a server-side fallbacks default option.